The Databricks integration for Claude connects Claude to an organization's internal data through Unity Catalog. Once connected, Claude can do three kinds of work with resources in the Databricks workspace: analyze the organization's databases, run custom business logic that the organization has defined, and access unstructured documents. Access is governed: when a user signs in with their own Databricks account, Claude reaches only the data and functions that the account has permission to use in Unity Catalog.